An academic support advisor is looking over a schedule that one of her students generated, and she asks how much of it to trust. Why does one topic get that many hours, and why does one subject come up so often?

The schedule came from the `study-plan` skill in the Law Student plugin of Anthropic's claude-for-legal repository, which holds that "A plan is opinion, not doctrine" and tells Claude to say clearly what is an estimate. Time-per-topic figures are general guidance based on typical commercial prep-course weightings. The skill has Claude flag them as estimates, because the student's real pace will differ. Subject weightings have a firmer basis: they are derived from the student's own reported weak subjects and session history, so the skill treats them as confident. The advisor can therefore read the hours as rough and the subject emphasis as drawn from the student's own record.